**A warehouse terminal that can't produce close-ups**

An engineer automates stock counts on a warehouse terminal. His capture code can grab the whole screen but not a sharper crop of one area, so every close-up request from Claude ends in an error. He also resends the same tool definition on each turn and would like it cached.

One declaration of the computer use toolset on the Claude API handles both needs. `zoom` is the member tool that captures a region at full resolution, and it is on by default. An environment that doesn't implement it should withhold it through `configs`, the per-member settings, rather than leave it enabled and return errors. Adding `cache_control` to the same entry places a prompt caching breakpoint at the toolset definition.

```json
{
  "type": "computer_toolset_20260801",
  "configs": {
    "zoom": { "enabled": false }
  },
  "cache_control": { "type": "ephemeral" }
}
```

This object goes in the request's `tools` array.